`client.beta().agents().update(...)` is the Java SDK method, in the beta namespace, that updates a Claude Managed Agents agent. Its first argument is the agent ID. Its second is an `AgentUpdateParams` object that carries the agent's current version and the field to change. Below, `agent` is the object returned earlier by `client.beta().agents().create(...)`, and the changed field is the system prompt.

```java
import com.anthropic.models.beta.agents.AgentUpdateParams;

var updatedAgent = client.beta().agents().update(agent.id(), AgentUpdateParams.builder()
    .version(agent.version())
    .system("You are a helpful coding agent. Always write tests.")
    .build());
```